A math interventionist must decide by tomorrow which students start in which group, and parents have asked him whether those placements are permanent.

The Flexible Grouping part of the math teacher plan in the `k12-lesson-differentiation` skill (anthropics/k12-teacher-skills) gives him three things. First, there is one bullet per tier, at most 15 words each, stating the placement signal for that tier. Second, ONE sentence states the evidence basis, such as "Placed based on prior exit ticket on [standard]" or, when no data was shared, "Default profile applied — no diagnostic data available". Third, the plan carries this note:

*Groups are revisable — revisit after the formative check.*

He can match students to the short signals, see what the placements rest on, and tell parents that the groups are meant to be revisited once the lesson's formative check comes back.